**`GrepOutput` in the TypeScript Agent SDK**

`GrepOutput` holds the search results of the `Grep` tool in the TypeScript Agent SDK. Its shape follows `mode`: `"files_with_matches"` returns a file list, `"content"` returns content with matches, and `"count"` returns the number of matching lines per file. Only `numFiles` and `filenames` are required, and every other field, including `mode` itself, is optional.

```typescript
type GrepOutput = {
  mode?: "content" | "files_with_matches" | "count";
  numFiles: number;
  filenames: string[];
  content?: string;
  numLines?: number;
  numMatches?: number;
  totalFiles?: number;
  totalLines?: number;
  appliedLimit?: number;
  appliedOffset?: number;
  timedOut?: boolean;
  stoppedByMessage?: boolean;
};
```